**Q: We've run on the Claude Messages API for a while, and sometimes a follow-up request doesn't reuse the prompt cache the way I expected. Can the API tell me why?**

It has request-level diagnostics for this, defined by two objects. `DiagnosticsParam` currently carries the previous response id, which is used for prompt-cache divergence reporting. The `Diagnostics` object gives the explanation: it says why the prompt cache could not fully reuse the prefix of the request named by `diagnostics.previous_message_id`. The earlier request is identified through that previous response id, and `Diagnostics` reports on reuse of that request's prefix. Both objects apply at the level of the whole request.